**Strange one: a harmless prompt was rejected before any model ran, and the complaint concerns my third fallback model. Bug?**

That's intended. With a `fallbacks` list in the server-side fallback beta, the Claude API validates the request against every model you named before the first model starts. Once each entry's settings resolve, the request has to be something you could send directly to each of those models.

In practice, if the request uses forced tool use, async tools, or `system` messages (mid-conversation changes), every listed model must accept or support that feature. Images sent with `"oversized_image": "error"` are checked against all listed models as well, and the target size given in the error fits all of them. Either remove the incompatible model or change the request.